At a retail company, a release engineer maintains a job that adjusts where monitoring data is delivered, and she would rather it not depend on her personal sign-in. She wonders which credential can still make those changes.

A service account's `org:admin` token can. Anthropic's Claude changelog entry dated December 16, 2026 names that token as one way to add, change or delete a telemetry destination, a place to which telemetry data is sent. Console API keys, including Admin API keys, cannot make those changes; they can only view and test destinations. If her job used one of those keys to edit destinations, she replaces it with the service account's `org:admin` token. The same entry lists two alternatives: OpenTelemetry settings in the Console, or an admin sign-in to the ant CLI with `ant auth login --admin --profile otel-setup`.